Consider an application whose server needs tools from a GitHub MCP server, where MCP means Model Context Protocol. Messages travel both ways: requests go out to the MCP server, and results come back. The piece that conducts this two-way conversation is typically contained within the application's own server, and it is known as the MCP client.